**We asked Claude Sonnet 5 at `medium` effort to fix one function. It fixed that function and touched nothing nearby. Bug, or expected?**

That's expected. Claude Sonnet 5 respects effort levels strictly, especially toward the low end of the scale. At `medium` and at `low`, it scopes its work to what you asked for instead of going beyond the request, which is good for latency and cost.

Effort is the parameter that trades intelligence against token spend, and `medium` is meant for cost-sensitive use cases that need to use fewer tokens and can accept trading off some intelligence. If that describes your tool, the narrow fix is the behavior you selected. Should you see shallow reasoning on complex problems at that level, raise effort to `high` or `xhigh`.